**Q: I'd love to help out with the Model Context Protocol, but I've never been part of an open source project. Do I have to apply or get approved before I count as a contributor?**

No application is needed. SEP-932, the Specification Enhancement Proposal created on 2025-07-08 that established governance for the Model Context Protocol (MCP) project, defined a Contributor as any individual who files issues, submits pull requests or participates in discussions. It required no formal membership and no approval.

Writing code isn't a condition either, since filing an issue or joining a discussion qualifies under that definition. Contributor was the first of four levels, followed by Maintainers, Core Maintainers and Lead Maintainers. SEP-932 is preserved as a historical record and does not reflect later changes.